**Q: Before I add the Find Your Great connector to Claude: none of its tools can write anything back to my account, correct?**

Correct, according to its Claude marketplace listing. The listing states that the Find Your Great connector has 44 tools and that all of them are read-only, adding that "the connector never writes to your account on behalf of an AI client." The tool names shown there fit that description, since each begins with `get_` or `list_`, as in `get_activity_detail` and `list_activities`. Claude can read your Find Your Great work record to answer questions or draft text such as an impact update, while the connector itself makes no changes to the account.